# Questions and Answers: Waiting, Retrying and Refreshing in Zoom Apps

The answers here reflect the Zoom Apps SDK troubleshooting guide in the Zoom plugin for Claude, part of Anthropic's knowledge-work-plugins repository.

**What should an app do if `config()` never returns?**
A hang means the SDK is not initialized. The guide recommends a timeout fallback of 3 seconds.

**And if `config()` throws?**
Outside the Zoom client, in a browser, an error is expected, so catch it with try/catch and show a browser fallback UI. Inside Zoom, check that capabilities match scopes.

**Why was a `postMessage` not received?**
The instances of the app were not connected. `connect()` has to come first, and the app must wait for `onConnect`.

**Why does `drawImage` fail in camera mode?**
CEF was not ready. The fix is to retry the call with exponential backoff.

**What accompanies `authorize()`?**
In-Client OAuth uses `authorize()` with `onAuthorized`. If `authorize()` doesn't work, the app is using the wrong OAuth flow.

**How do HTTP 400 and 403 differ?**
A 400 during OAuth token exchange indicates a wrong redirect URI, which must be exactly the same in the Zoom Marketplace and in code. A 403 from the Zoom REST API indicates an expired token, and the app should implement refresh using `refresh_token`.

**What can be logged while debugging?**
The first call below yields the supported APIs. The object returned by the second exposes `unsupportedApis`, `clientVersion` and `runningContext`.

```javascript
const { supportedApis } = await zoomSdk.getSupportedJsApis();
const config = await zoomSdk.config({...});
```